Last week, a patent prior-art search tool gave attorneys a note after nearly every lookup. This week the notes are sparse. The model is still Claude Opus 5.6, but the developer raised the effort setting and let each search run through many more database calls.

Both changes explain the drop. The notes are progress updates, written between tool calls and shown by the Messages API in beta when `thinking.display` is `"updates"` and `thinking-display-updates-2026-08-18` is sent. Claude Opus 5.6, like the other supported models, writes fewer of them at higher effort and in long chains of tool calls.

The display setting isn't at fault. To get more notes, the developer says in the system prompt when they are wanted, such as before the first tool call and at the end. The interface must also cope with steps where Claude skips an update.